A directory can be a Claude Code marketplace and a plugin at once, holding both `.claude-plugin/marketplace.json` and `.claude-plugin/plugin.json`. From Claude Code v2.1.289, validating it covers the marketplace, the plugin manifest, and the plugin's component files. The general order of preference is the marketplace manifest when present, then the plugin manifest, and finally, with no manifest at all, the component files (skills, agents, and commands). This is how `claude plugin validate` handles a directory path.

```bash
claude plugin validate <path>
```